A podcast producer keeps a short recording that captures the pacing she wants in episode intros. Her workaround has been to type out a transcript, which drops the pauses and tone that made the clip useful. If her templates come from a server built on the Model Context Protocol (MCP), version 2026-07-28, a prompt message can hold the sound through audio content.

Prompts are message templates that MCP servers expose to clients, and audio content serves multi-modal interactions where audio context matters. Its form is:

```json
{
  "type": "audio",
  "data": "base64-encoded-audio-data",
  "mimeType": "audio/wav"
}
```

The value in `data` MUST be base64-encoded, and a valid MIME type naming the format MUST accompany it. For her WAV clip, the server encodes the file as base64 and uses `audio/wav` as the `mimeType`.